A trip planner asks Claude for a museum's opening hours. Claude attempts an address that nobody supplied, and the fetch comes back with `url_not_in_prior_context`.

This is a security rule of the web fetch tool in the Claude Messages API. The tool can fetch only URLs that have already appeared in the conversation context, in one of three places:

* user messages
* client-side tool results, meaning output from tools the application runs
* earlier web search or web fetch results

The error is returned when the URL never appeared earlier, or when it appeared only in sources excluded by the tool's optional `url_sources` parameter.

The developer can include the museum's link in the user message, return it from a client-side tool, or enable web search next to web fetch so that search results supply the address:

```json
{
  "tools": [
    { "type": "web_search_20250305", "name": "web_search", "max_uses": 3 },
    { "type": "web_fetch_20250910", "name": "web_fetch", "max_uses": 5 }
  ]
}
```